**Who decides which old thinking stays in the conversation, me or the API?**

The model does by default, and you can override it. When you send thinking blocks back to the Claude API, each model has its own rule for which ones remain in the context, so you don't need to remove any yourself. Claude Sonnet 4.6, for example, keeps thinking from all earlier turns, while Claude Haiku 4.5 keeps only the turn in progress.

To change the default in either direction, keeping more or keeping less, use thinking block clearing. It covers progress updates as well as thinking. Clearing has a caching cost: cached messages miss from the cleared block on, though the cached tools and system prompt are kept.